An operator is leaving a bike-share company, and the team wants to replace the secret that connects its fleet-status agent to an internal server. Someone proposes killing the whole connection and rebuilding it.

The connection is an MCP tunnel on Claude Platform (research preview), and the secret is the tunnel token, which the tunnel stack inside the network dials in with. The Claude Console has two separate admin actions here. **Rotate token**, in the **Connection** section of the tunnel's detail page, invalidates the current token and issues a new one. It does not sever cloudflared connections that are already established, so the team can rotate, redeploy with the new value and let the old connections drain.

**Archive**, in the tunnel's row menu, stops the tunnel from accepting connections immediately and permanently. Since the agent is still in use, rotation is the action that fits.